**Typed `client.agents` in my editor and got nothing. Where do the Claude Managed Agents resources live in the SDKs, and are the names the same across languages?**

They all sit under the `beta` namespace. Python and TypeScript use `client.beta.*` and share method names, while Go uses `client.Beta.*` with capitalized names. Go also swaps two verbs: `create` becomes `New`, and `retrieve` becomes `Get`.

| Python / TypeScript | Go |
| --- | --- |
| `client.beta.agents.create` | `client.Beta.Agents.New` |
| `client.beta.sessions.retrieve` | `client.Beta.Sessions.Get` |
| `client.beta.vaults.list` | `client.Beta.Vaults.List` |

Two spellings break the pattern. Go's event streaming method is `StreamEvents`, not `Stream`, and TypeScript writes the `deployment_runs` resource as `deploymentRuns`.